A contractor joining an agency's software team is used to running Claude Code with no confirmation prompts at all. On her agency account, she cannot use that way of working.

Claude for Government governs it with the **Bypass-permissions mode** setting, which is **Blocked** by default. The setting decides whether members can use the mode that skips permission prompts. That mode is called bypass-permissions mode in Claude Code and **Skip all permissions** in Claude for Microsoft 365. A tenant administrator or organization owner changes it under **Integrations** on the admin portal's **Config** page. Its reach has conditions: Claude Code where the agency has the **Claude Code** section on the Config page, Claude Desktop 1.46388.1 or later (earlier versions ignore it), and Claude for Microsoft 365 where the agency has the **Microsoft 365 features** card.